Suppose you set up a git worktree by hand, moved into that separate checkout, and started a Claude Code background session there. Deleting that session later does not take the directory with it. It stays where it is so you can keep working in it or remove it when you choose. It makes no difference whether the deletion came from `claude rm` or from agent view, the research-preview session list opened with `claude agents`: both leave a user-created worktree on disk when the session was started inside it.